# Timeline of one session: React Native and the Zoom Video SDK

This timeline follows a single video session in a React Native mobile app, using the typical flow given by the "React Native Video Sessions" use case. That use case belongs to the general skill of the partner-built Zoom plugin for Claude, found in Anthropic's knowledge-work-plugins GitHub repository. The flow has five steps, and only the first happens on the backend.

| Step | Actor | What happens |
|---|---|---|
| 1 | Backend | Signs a short-lived Video SDK JWT |
| 2 | App | Initializes the SDK provider and listeners |
| 3 | App | Joins the session with a tokenized config |
| 4 | App | Drives helper APIs and event-based UI state |
| 5 | App | Leaves the session and cleans up resources |

**Before joining.** Steps 1 and 2 are preparation. A JWT is a JSON Web Token, and in this flow the backend signs it and its lifetime is short. On the device, the provider and listeners are set up before any join takes place.

**Joining and running.** Step 3 is the join, made with a tokenized config. Step 4 covers the live session. The helper-based features that the use case names are chat, share, recording and transcription. The use case is aimed at fully custom UX instead of the Zoom Meeting UI, and the app built on `@zoom/react-native-videosdk` for iOS or Android manages its UI state from events.

**Ending.** Step 5 pairs two actions, leaving the session and cleaning up resources.